Video generation, brand extraction, ad creation and design management all reached the QuickDesign CLI in one release. Videos from Sora 2, Kling and Seedance 2.0 (reference-to-video included), plus UGC and upscale, came through `video`; scraping and SSE-streamed Brand DNA through `brand`; single-concept and Advantage+ ads through `ad-creator`; and PostgREST-direct list, get, delete and download operations through `design`. The README roadmap assigns this set to @quickdesign/cli v0.2 and shows it as finished.